Nine areas of an HR platform, running from Leave, Attendance and Recruitment through Onboarding, Expenses and Helpdesk to Performance, Talent and Payroll self-service, can be reached from Claude through one integration. That integration is the MCP (Model Context Protocol) server from Darwinbox, the HR platform concerned. The claim that the connection is secure and aware of permissions comes from the Darwinbox plugin's listing in the Claude marketplace.